**Launching a local MCP server with environment variables**

To run a Model Context Protocol (MCP) server on the local machine and give it settings such as an API key or log level, a Claude Code plugin states the program in `command`, its arguments in `args`, and the variables in an optional `env` object:

```json
{
  "my-server": {
    "command": "${CLAUDE_PLUGIN_ROOT}/servers/custom-server",
    "args": ["--config", "${CLAUDE_PLUGIN_ROOT}/config.json"],
    "env": {
      "API_KEY": "${MY_API_KEY}",
      "LOG_LEVEL": "debug",
      "DATABASE_URL": "${DB_URL}"
    }
  }
}
```

The server then runs as a child process. This is the stdio server type, which the plugin-dev plugin's mcp-integration reference shows without any `type` key.